# Pre-launch checklist: betas to set when creating a tool runner

The tool runner in the Claude API SDKs (Python, TypeScript, C#, Go, Java, PHP, and Ruby) is itself in beta, and three of its advanced features each have an additional beta requirement. Check these before the first long run.

**Will the task outgrow the context window unattended?**
Use compaction at a token threshold. Once the conversation reaches the threshold, which you can set, the API summarizes it, and the runner includes that summary in its later requests automatically.
- Put an entry of type `compact_20260112` in the `edits` array of `context_management`.
- Create the runner with the `compact-2026-01-12` beta. The runner will not add it for you.

**Should your code pick the moment to compact?**
Use compaction on demand. Call `compact_before_next_turn()` in Python, `compact_before_next_turn` in Ruby, `compactBeforeNextTurn()` in TypeScript, Java, or PHP, or `CompactBeforeNextTurn()` in C# or Go. Compaction then happens before the runner's next turn.
- Send the beta header that this call needs.
- Confirm that `context_management` has no `compact_20260112` entry. A runner holding one can't compact on demand, so the two kinds don't share a runner.

**Will the tool set change during the loop?**
Use `add_tools()` and `remove_tools()`. Their names are `addTools()` and `removeTools()` in TypeScript and PHP, `addTool()` and `removeTool()` in Java, and `AddTools()` and `RemoveTools()` in C# and Go.
- Create the runner with the `inline-tools-2026-09-15` beta.
- Confirm that your platform accepts that beta.
- Confirm that your model supports mid-conversation system messages and tool changes.

The two named betas, `compact-2026-01-12` and `inline-tools-2026-09-15`, both belong on the runner when it is created, so decide on those features up front.